A product manager at a translation service wants to offer clients no-retention handling of their Claude requests, but can't find the agreement that legal needs to read.

The agreement for offering zero data retention (ZDR) to end customers is in Anthropic's Verification Portal, at https://portal.anthropic.com/programs/platform-terms, under **Platform Zero Data Retention terms**. He looks there for terms that cover his end customers' traffic. If the organization is on Claude Platform on AWS or Claude Models on Google Cloud (Anthropic managed), he opens the portal from the Claude Console.

When the portal shows no such terms, he asks the company's account team three things: whether it can offer ZDR, which terms apply, and how to accept them. A company with no account team asks the Anthropic sales team at https://claude.com/contact-sales. One that accepted ZDR terms earlier asks its account team whether new ones are needed.